**Decision guide for a Zoom App frontend**

A Zoom App's frontend is a web page running in the Zoom client's embedded browser. These choices follow the Zoom Apps architecture reference in the Zoom plugin of Anthropic's knowledge-work-plugins repository.

**If the page needs Zoom's meeting, user or UI APIs,** it goes through `@zoom/appssdk`, the SDK that serves as the bridge to the Zoom client. The import is `import zoomSdk from '@zoom/appssdk'`, and typical calls are `zoomSdk.config({...})` and `zoomSdk.getMeetingContext()`.

**If the page needs to open a URL,** the call is `zoomSdk.openUrl()`, because the embedded browser supports `window.open` only in a limited way.

**If a design depends on a browser extension, or on browser-level storage shared across different apps,** it will not fit. The embedded browser offers neither.

**If the app uses cookies,** they require `SameSite=None; Secure`.

**When writing the Content Security Policy,** it must allow `frame-ancestors zoom.us *.zoom.us`.

**If a user opens the app again after installing it,** authorization uses In-Client OAuth, a flow in which the user approves inside Zoom:

1. The frontend calls `zoomSdk.config({...})`.
2. It then calls `zoomSdk.authorize({ codeChallenge, state })`.
3. A Zoom popup collects the user's approval, and the browser is not redirected.
4. The `onAuthorized` event delivers an authorization code.
5. The frontend forwards the code to the backend, which exchanges it with the `code_verifier` for tokens, and the app is authorized.